**Claude Code v2.1.330 and recurring task expiry**

Claude Code v2.1.330 marks the change in how long recurring session-scoped scheduled tasks live. Before that version, they expired after 7 days. A recurring task now expires 30 days after it is created. The longer lifetime doesn't extend to older tasks: fixed-interval loops, such as one started with `/loop 5m`, and other recurring tasks that were created on versions before v2.1.330 keep their 7-day limit.